**Cancelled jobs and outdated installs**

Walter operates a job queue in which users often cancel a request before a worker picks it up. He added a guard so that no agent process would be launched for a job already cancelled. A few old workers also carried an outdated Claude Code, and he wondered what became of their processes.

Version 0.3.349 of the Claude Agent SDK for TypeScript covered both cases. It changed `query()` to start no Claude Code process when `options.abortController` is already aborted. The query fails with the usual `AbortError`, which Walter's existing cancellation handler catches.

It also changed a session that the SDK refuses, as when Claude Code is too old. Such a session stops its process at once on macOS and Linux, and it aborts `SpawnOptions.signal`. The immediate stop was announced for those two platforms.